About 750k words in 1M tokens is an estimate that holds only for Claude models predating the current tokenizer. For a model on the newer one, the figure is lower, near 555k words or 2.5M Unicode characters per 1M tokens, so the same text takes more tokens than before. The dividing line is Claude Opus 4.7, the model that introduced the current tokenizer.